**I need to change a session's agent config mid-project, then archive the session later. What has to happen to the workflow runs first?**

Both operations call for closing the runs beforehand. In Claude Managed Agents (beta), you can close a session's dynamic workflow runs in two ways: send a `user.message` asking the agent to stop them, or wait until every run has sent `workflow_run.status_ended`. Waiting can stall, because a paused run might not end by itself, and a `user.interrupt` ends no run. With all runs ended, `sessions.update()` can change the session's `agent`; before that it returns 400 with `workflow_run_open`. Archive and delete have one more step: send the request once the session is `idle`.